**Schema design: a warehouse table for Claude cost rows**

The table stores rows from `GET /v1/organizations/analytics/cost`, the USD endpoint of Claude Platform's Usage and Cost Analytics API (beta). Each column choice follows from how the API behaves.

**Dimension columns are nullable.** The API reports by dimensions such as `model`, `workspace_id`, `api_key_id`, `service_tier`, `product` and `actor`. One request can group by five at most, and any dimension outside the grouping arrives as `null`.

**There is no `description` column.** That grouping belonged to the legacy `cost_report` and is gone here. The table has `cost_type` and `token_type` columns, since `/cost` can split on both without spending any of the five grouping slots.

**Money is stored as exact decimals, in cents.** `amount` and `list_amount` are decimal strings in cents, so `"12345"` is $123.45. `amount` has discounts applied and credits not yet applied. `list_amount` is the list price.

**Each load records `data_refreshed_at`.** The field marks where complete data ends. Data normally arrives within 4 hours but may need 24, so the loader sets `ending_at` at or before a value it has already seen.

**Old rows can be overwritten.** Even closed months may be revised. Billed amounts come from the invoice, and the table's description says that.

**Priority Tier needs a second source.** Requests under a Priority Tier commitment add zero token cost on `/cost`, and the commitment fee is absent from this data. Their volume is on `/v1/organizations/analytics/usage` under `service_tier: "priority"`. The legacy `cost_report` can't fill the gap, as it leaves out Priority Tier costs too.